**Q: I saw Claude Sonnet 5 mentioned in connection with Replay Theater. So the mod sends my diffs to Sonnet 5 to build the replay?**

It doesn't. The Replay Theater mod itself does not call a model. It builds the replay from the Edit, Write and MultiEdit tool calls that it records during a turn in Claude Code, keeping the file and the text before and after each edit.

The model's name comes from the account of how the mod was made. Replay Theater was built with Claude in Claude Code, and its test runs and screenshots used Claude Sonnet 5. The transcript of that build was not shared, as the build ran in an internal workspace.